**The Zoom plugin's Electron sequence diagram**

The sequence diagram on the Zoom plugin's Electron Meeting SDK "Lifecycle Workflow" page lists eight actions an Electron app performs in order. It begins with `initSDK` and `authWithJwt`, then has the app create or get the meeting service and call `joinMeeting` or `startMeeting`. After that the app subscribes callbacks and applies controller actions. The last two entries are `leaveMeeting` and cleanup. The Zoom plugin is a partner-built plugin for Claude in anthropics/knowledge-work-plugins.